**Q: Is creating the `self_hosted` environment enough to go self-hosted, or is there more to stand up?**

The environment is one of three additions. Switching Claude Managed Agents (beta) to a self-hosted sandbox introduces the `self_hosted` environment itself, an environment key that you generate in the Claude Console, and a worker that you run. The worker is the program that performs the agent's bash and file tool calls on your machines, and it authenticates with the environment key. Two platforms drop the key: on Claude Platform on AWS and Claude Models on Google Cloud (Anthropic managed), the worker uses the platform's credentials instead. The self-hosted sandboxes quickstart walks through the environment, the key, and the worker.